**The Cookbook's label-reading tool returns bare integers like 15 and 30. How do I know whether those are grams or milligrams, or per serving versus per package?**

The units live in the schema. In the Claude Cookbook's "Using vision with tools" recipe, each property of the `print_nutrition_info` tool has a `description` that spells out both the unit and the basis. Calories are a count per serving. Total fat, total carbohydrates and protein are in grams per serving. Cholesterol is the exception, measured in milligrams per serving:

```python
"total_fat": {
    "type": "integer",
    "description": "The amount of total fat in grams per serving",
},
"cholesterol": {
    "type": "integer",
    "description": "The amount of cholesterol in milligrams per serving",
},
```

A `total_fat` of 15 therefore means 15 grams in one serving, while a `cholesterol` of 30 means 30 milligrams.